Bandwidth spiked overnight, and a database administrator wants to know which flow caused it. Her first sorted list puts the large, unchanging replication stream on top, which tells her nothing.

The claude-tag-oncall plugin for Claude Tag anticipates this in `references/charts.md`. Its ingress/egress graph, a chart of traffic in and out at a boundary, breaks the change down by source→destination pair. The breakdown is drawn as stacked areas over the window or as ranked bars for the spike window, sorted so that the pair carrying the change leads.

Ranking is by growth against a pre-spike baseline, not by absolute size. The reference gives the reason: otherwise the biggest steady flow is always first and says nothing. Ranked by growth, her list leads with the pair that actually rose.